**Porting a Claude Haiku 4.5 tool agent to Amazon Bedrock through `bedrock-runtime`. How do I pass the beta that lets it think between tool calls?**

Put it in the request body. On Amazon Bedrock (`bedrock-runtime`), the beta name goes into an array called `anthropic_beta`, next to your other request fields:

```json
{
  "anthropic_beta": ["interleaved-thinking-2025-05-14"]
}
```

The value is an array even when it holds one name. This beta matters for extended thinking, the deprecated mode that uses thinking type `"enabled"` and a fixed `budget_tokens`. Without it, Claude Haiku 4.5 doesn't think between tool calls, and since that model has no adaptive thinking, the beta is its only route to interleaving.